**Case study: a staging replay that Claude's cache diagnostics could not compare**

A team wanted to reproduce a production prompt cache miss in staging. They took the `id` of a production response from the Claude Messages API and sent it from their staging workspace as `diagnostics.previous_message_id`, the field that tells cache diagnostics which earlier request to compare against. The reply carried a `cache_miss_reason` of type `previous_message_not_found`, and `usage.cache_read_input_tokens` was zero.

**Why the lookup failed.** The comparison runs on a fingerprint, a record made only of cryptographic hashes and token-count estimates. The API creates one only for requests that include the `diagnostics` object, files it under the response `id`, and scopes it to the organization and workspace that ran the request. It is kept briefly and serves no other purpose, and the raw prompt text and Claude's output are not stored for this feature. A request from another workspace or organization cannot use that fingerprint, so the result is `previous_message_not_found`.

**How the team confirmed it.** They were calling the Claude API, so they placed the two responses side by side and read the `anthropic-workspace-id` header on each. The values differed. On Claude Models on Google Cloud (Anthropic managed), the equivalent check is the workspace ID in the two request URLs.

**What they almost concluded.** One engineer took the zero cache reads together with the miss reason as proof that the prompt had changed. That reading does not hold. `previous_message_not_found`, like `unavailable`, means that no comparison was produced, so it cannot be weighed against the cache read count. A `cache_miss_reason` of `null` is excluded too: the comparison is still pending, and the next turn is the one to check.

**The fix.** They sent both requests from the staging workspace, each with `diagnostics` included.